# Decision Guide: Where to Look for What You Need on Skills for Claude

Skills are folders of instructions, scripts and resources that Claude loads for specialized tasks. The right starting point depends on the goal.

**If you want to learn about the Agent Skills standard,** go to agentskills.io. The GitHub repository anthropics/skills is Anthropic's implementation of skills for Claude, and its README points to that site for information on the standard. The repository also carries the Agent Skills specification in its `./spec` directory.

**If you want examples to study,** open `./skills` in anthropics/skills. The examples there cover Creative & Design, Development & Technical, Enterprise & Communication, and Document Skills.

**If you want to write a skill of your own,** begin with the skill template in `./template`. A basic skill is just a folder holding a `SKILL.md` file, which opens with YAML frontmatter and continues with markdown instructions, examples and guidelines for Claude to follow while the skill is active. The repository's template-skill is offered as the starting point.

**If you work in Claude.ai on a paid plan,** the repository's example skills are all already available to you. The support article "Using skills in Claude" has the instructions for using them and for uploading custom skills.

**If you want to see a skill aimed at a particular software product,** check the README's Partner Skills list. It calls skills a great way to teach Claude to get better at using specific pieces of software, and it highlights "Notion Skills for Claude" from Notion.